"Impressively high-signal" was how Notion's Ben Kraft described an AI code reviewer that he said had caught several real bugs before customers saw them. At The Browser Company, Brian Michel said the tool "strikes a good balance between showing problems and not being annoying" and that he can iterate faster. Ramp's Head of Engineering, Nik Koblov, credited its automatic comments with catching subtle errors before they become bugs. All three were speaking of Graphite Reviewer, powered by Claude, in Anthropic's case study on Graphite.